**Q: Does `workspace_id` in the Anthropic Terraform provider select where resources get created?**

Normally it doesn't. On the Claude API, `workspace_id` is an optional check. Your credential decides which workspace the provider acts in, and if that differs from the pinned ID, the provider stops with an error.

```hcl
provider "anthropic" {
  organization_id = "00000000-0000-0000-0000-000000000000"
  workspace_id    = "wrkspc_00000000000000000000000"
}
```

The ID is listed under Workspaces in the Claude Console. One credential type behaves differently: a personal or service account key that is scoped to the organization acts in whichever workspace `workspace_id` names. For other workspace-bound credentials, changing the argument alone won't move the provider to another workspace.